A segmentation fault in a Node.js app that receives live Zoom media over RTMS points to the runtime version, according to the partner-built Zoom plugin's RTMS SDK quickstart in anthropics/knowledge-work-plugins. The fix it names is an upgrade: version 20.3.0 is the minimum, and 24 LTS is the recommended release. That guidance applies to Zoom's `@zoom/rtms` package.